Say a team has one project working and now wants a staging project to call Claude as well. Three of the four setup steps have to be done again inside the staging project: turning on the two required services, setting up the Anthropic organization, and opening the Claude Console. The one step left out is subscribing in Google Cloud Marketplace. That is the procedure for adding a project to Claude Models on Google Cloud (Anthropic managed).